No Claude Fable or Claude Mythos model is listed for resuming a long response on Microsoft Foundry (hosted on Azure). An application there that needs more output in a turn than one request allows can choose from three Opus versions (Claude Opus 5.5, 5 and 4.8), three Sonnet versions (Claude Sonnet 5.6, 5.5 and 5) and Claude Haiku 5.5. Those seven models make up the offering's support for the Messages API beta named Resumable Messages.